`anthropic.APIError` is the parent class of the exceptions that the Anthropic Python SDK raises in two situations: when it can't connect to the API, and when the API returns an error response with a 4xx or 5xx status. What the SDK raises is a subclass, so catching the parent covers both cases.

```python
import anthropic

client = anthropic.Anthropic()
try:
    client.messages.create(
        max_tokens=1024,
        messages=[{"role": "user", "content": "Hello, Claude"}],
        model="claude-opus-5-6",
    )
except anthropic.APIError as e:
    print(e)
```